**Worked example: mapping a project to the Vertex AI course on Claude Academy**

A developer plans an assistant that answers questions about a set of product manuals, using Claude on Google Cloud's Vertex AI. She opens the Claude Academy course "Claude with Google Cloud's Vertex AI" and maps her task list onto its modules.

Her first tasks are to get set up and send a request. Both belong to the module Accessing Claude with the API, which has lessons on accessing the API, Vertex AI setup and making a request. The same module covers multi-turn conversations, system prompts, temperature, response streaming, controlling model output and structured data, so she plans to finish all of it.

Next she needs a way to find relevant passages in the manuals. The Retrieval Augmented Generation (RAG) module teaches text chunking strategies, text embeddings, and the full RAG flow along with how to implement it. Its later lessons add BM25 lexical search, a multi-index RAG pipeline, reranking results and contextual retrieval.

She also wants to learn about citations and prompt caching. Those topics sit in Features of Claude, where one lesson is devoted to the rules of prompt caching. Extended thinking and image support are taught in that module too.

Her plan uses three of the course's eight topic modules. The five she has not yet scheduled are Prompt evaluation, Prompt engineering techniques, Tool use with Claude, Model Context Protocol, and Agents and workflows.